A property manager's software sorts tenant maintenance requests with direct calls to Claude Haiku 5.5 that skip the reasoning step. The developer is rebuilding part of it on Managed Agents and cannot find the matching switch for the agent.

No such switch exists. In Managed Agents, thinking is always on, and the way to get faster or cheaper responses is to lower effort on the agent's model.

Turning off thinking is a Messages API feature: it applies to `/v1/messages` requests that include `thinking`, and only on select models. There, `thinking.type` is set to the value that the model accepts. Claude Haiku 5.5 takes `disabled` and Claude Sonnet 5.5 takes `between_tools`, both at `high` effort or lower. If measurements show that the sorting step is too slow even at `low` effort, keep that step on the Messages API.